**Is there a tool that shows every scheduled cron job in my agent?**

*I'm using the TypeScript Agent SDK. Claude has scheduled a few recurring prompts, and I want a way to see all of them, including any that were saved to disk. What arguments does the listing tool need?*

It needs none. The tool is `CronList`, and its input type in `@anthropic-ai/claude-agent-sdk` is an empty object:

```typescript
type CronListInput = {};
```

`CronList` covers two kinds of job. Durable jobs, the ones persisted so that they survive restarts, come from `.claude/scheduled_tasks.json`. Session-only jobs come from the current session. A single call lists both kinds, and the input has no field for narrowing the list to one of them.